To let a teacher skim a tiered design and judge its coverage before documents exist, Claude lays out the real tasks that below-, at- and above-level students will do, with 2–3 bullets per tier explaining the changes and the reasons. A single line confirms the lesson, standard and grade, and another gives the common essential question or core task plus the regroup rule. Names for tiers, tasks, phases and sections are borrowed from the documents being previewed. Anthropic's k12-lesson-differentiation skill specifies these contents for its quick draft.